Rafael's booking assistant for a bike repair shop can chat, but it can't check the calendar. His workaround is to copy the whole week's schedule into each message. He wants Claude to work with his own code instead.

That subject is tool use, taught in the "Tool use with Claude" module of the Claude Academy course "Building with the Claude API". After an introduction and a project overview, the lessons cover tool functions, tool schemas, handling message blocks and sending tool results. The module then moves to multi-turn conversations with tools, implementing multiple turns, and using multiple tools, which suits Rafael's plan for both a calendar lookup and a parts lookup. The final lessons cover fine-grained tool calling, the text edit tool and the web search tool. "Quiz on tool use with Claude" ends the module.